During code review of a warehouse shift-handover tool, a teammate asks at which points the Rust function talking to Claude can pause or bail out early. The author wants a full list before adding log lines.

The streaming pattern in the Claude API Rust SDK has three such steps, each awaited, each fallible, and each written with `.await?`:

```rust
let mut stream = client.messages().create_stream(params).accumulate().await?;
while let Some(event) = stream.try_next().await? {
    if let Some(text) = event.text_delta() {
        print!("{text}");
    }
}
let message = stream.final_message().await?;
```

First comes opening the stream with `create_stream(params).accumulate()`, where `accumulate()` makes the stream build the final message too. Second is `try_next()`, awaited for every event. Third is `final_message()`, which yields the complete message. Since the SDK doesn't retry a stream after it starts, a failure midway through the handover note reaches the application.